**Q: Once we hook our own cloud key up to Claude Enterprise, are we able to pull it back later? And where do I find out what that affects?**

Your organization can revoke the key. Under customer-managed encryption keys (CMEK), an eligible Claude Enterprise organization holds the key in its own cloud account and uses it, instead of a key Anthropic manages, to encrypt certain new Claude data at rest. For the scope of revocation, read the CMEK docs, which explain what revoking the key covers. Keep in mind which content the key encrypts in the first place: only content stored after an Owner or Primary Owner connected it.